Tags on a claude.ai chat are key-value pairs, such as a cost code, that users set on chats that aren't in a project. They are available to eligible Claude Enterprise organizations. In the Compliance API, List chats and Get chat messages both return a `tags` object that maps each key to its current value:

```json
{"cost_code": "CC-4410"}
```

Users can set tags on local sessions and on remote sessions too.